# Audit recipe: find retired Haiku IDs and old tool versions in a repository

Claude Haiku 3.5 and Claude Haiku 3 have been retired on the Claude API, on Amazon Bedrock, and on Claude Models on Google Cloud (Google managed). This recipe locates the strings in Messages API code that must change for Claude Haiku 5.5.

Search for old model IDs, then for tool identifiers:

```bash
grep -rnE "claude-3-5-haiku|claude-3-haiku" .
grep -rnE "code_execution_|text_editor_|undo_edit" .
```

Handle each match as follows.

| Match | Action |
|---|---|
| `claude-3-5-haiku-20241022` | Change to `claude-haiku-5-5`. |
| `claude-3-5-haiku-latest` (alias of the previous ID) | Change to `claude-haiku-5-5`. |
| `claude-3-haiku-20240307` | Change to `claude-haiku-5-5`. |
| `claude-3-5-haiku@20241022` on Claude Models on Google Cloud (Google managed) | Change to `claude-haiku-5-5`. |
| `code_execution_20250522` | Move to `code_execution_20250825` or a later version. |
| An older text editor version | Move to `text_editor_20250728`. |
| `undo_edit` | Remove the dependency on it. |

Code that runs on Amazon Bedrock takes the Claude Haiku 5.5 ID for that platform.

The code execution row exists because `code_execution_20250522` is the Python-only version, and the versions that Claude Haiku 5.5 accepts begin at `code_execution_20250825`.

The two text editor rows belong together. Version `text_editor_20250728` goes by the tool name `str_replace_based_edit_tool`, so check any code that dispatches on the tool's name. That version offers no `undo_edit` command, so a handler written for that command has nothing to respond to.

A string search finds identifiers only. Thinking settings, sampling parameters, stop reasons, and prompts need their own review during the move to Claude Haiku 5.5.